**Worked example: two turns with the hosted claude-cookbooks research agent**

The hosting example in Anthropic's claude-cookbooks repository serves its research agent over HTTP. Suppose a client picks the session identifier `report_1`.

**Validating the name.** A `session_id` must match `^[A-Za-z0-9][A-Za-z0-9_-]{0,63}$`. The value `report_1` passes, since it begins with a letter and continues with letters, an underscore and a digit. A value such as `_report` fails because the first character has to be alphanumeric, and the server answers 400.

**First turn.** The client posts a prompt:

```
POST /sessions/report_1/messages
Authorization: Bearer <token>
Body: {"prompt": "<user message>"}
```

The `Authorization` header is required on `/sessions/*` only when the optional variable `AGENT_AUTH_TOKEN` has been set on the server, and `/health` stays open even then. No session called `report_1` exists yet, so the server creates it and replies 200 with a `text/event-stream`.

**Reading the stream.** Three event types can appear:

```
event: message  — data is a serialized SDK message
                  (SystemMessage | AssistantMessage | ResultMessage)
event: done     — turn complete
event: error    — data is {"message": "..."}
```

**Second turn.** Posting to the same path again resumes the existing session. The new stream carries only the events of this turn and does not replay earlier history.

**A limit of the token.** The bearer token does not scope session_ids to callers, so it does not tie `report_1` to the client that created it. The README calls the token a minimal stand-in for a gateway, not a replacement for one.